# Post-incident review: two mismatches found during year-end reconciliation

**Background.** A team stores Claude Enterprise cost and usage rows, pulled from the Usage and Cost Analytics API and the Claude Enterprise Analytics API, and separately archives chats through the Compliance API.

**Mismatch 1: November's total had grown.** A fresh report showed more spend for November 2026 than the stored copy. No new charges were involved. From December 22, 2026, these reports began showing some costs during the month instead of after it closes, so November and December 2026 totals could exceed earlier saved ones. The team requested both months again and overwrote its saved rows. The reload first crashed, because the same release allowed `model`, `product` and `context_window` to be `null` in data from November 1, 2026 (UTC). The loader was changed to accept `null` in all three fields.

**Mismatch 2: archived chats lacked some files.** Old logs held 400 responses reading `Invalid claude_gen_file_id format`. Until December 11, 2026, a bug made the Compliance API's generated-file download and metadata endpoints reject IDs starting with `claude_file_`. The team had logged the failed IDs and selected them for retry in Python:

```python
retry_ids = [i for i in failed_ids if i.startswith("claude_file_")]
```

Had the IDs been discarded, the fix would have been to export the chats again and download whatever was missing.

**What stayed the same.** The December 28, 2026 release note confirmed that both endpoints accept every ID in a chat message's `generated_files` array, so the exporter code that sends those IDs needed no edit.